Felt Maps, the Claude marketplace plugin for mapping and analyzing geospatial data, has four upload and import tools. Two carry "upload" in their names, `upload_contents_to_map` and `prepare_file_upload`. The other two carry "url" in their names, `import_layer_from_url` and `refresh_url_layer`. Uploading files is one of the capabilities that the plugin's listing names.